**Design note: the `(case, rep)` slot in a Claude API eval runner**

An eval that repeats each case identifies every trial by a pair: the case and the repetition number, written `(case, rep)`. Four rules follow from treating that pair as the unit of measurement.

*What may fill the slot.* Only an attempt that produced a scorable output is written to `results.jsonl`. An attempt with nothing to score is written to the sidecar file `errors.jsonl`, labeled with its failure class: harness/serving error, timeout, or served-model mismatch. If such an attempt were written to `results.jsonl`, it would take the slot, block a resumed run from filling it, and count a plumbing fault against the model.

*What the row records.* Each row with output stores its `stop_reason`. A response that ran into `max_tokens` also gets `status: truncated`. The report counts that row and displays it, but does not average it in as a wrong answer.

*What the trial starts from.* Every pair begins in a fresh environment. Files, database rows, git history, environment variables and cached results from earlier trials must be gone. Leftovers carry one case's side effects into another case's score, give an agent hints from a previous run, and make the outcome depend on execution order.

*What stays fixed between trials.* Variance between runs should come from the system under test, so the setup removes other sources: unseeded randomness, unordered iteration that reaches the model or grader, paths built from timestamps, and stochastic simulators with no fixed seed. The runner pins its seeds, sorts whatever is order-sensitive, and uses the sampling parameters planned for production.